A storm cut power to the small server room of a community radio network for nine hours. The collector that forwards security sign-offs looks back only 4 hours per run, so part of the outage lies outside its reach once it restarts.

The daily re-read covers this case for Security posture activities in the Compliance API Activity Feed on Claude Platform. Once a day, run the same paging loop with a 15-day look-back window in place of 4 hours:

```text
query = activity_types[]=org_security_control_attestation_updated
      & created_at.gte={now - 15 days}
      & order=asc
      & limit=5000
```

It reads the activities missed when the frequent runs failed or stopped for longer than 4 hours. It also reads an activity that becomes queryable up to 14 days after its `created_at`. Activities whose `id` is already stored are skipped.